If a PagerDuty API token sees only what certain teams own, one explanation is the role behind it: a Limited User's visibility stops at what their teams own, and user tokens inherit the user's role. A token that cannot change anything at all may be a read-only account token, which is unable to mutate data. Both limits come from the token notes in the claude-tag-plugins `pagerduty-api` skill.